A community radio station's show-prep tool has two complaints on file. Every request repeats the same long style guide, which feels slow and costly. Producers also attach interview notes of unpredictable length, and nobody knows in advance whether they fit.

Claude Platform has a different feature for each. Prompt caching addresses the repetition: it caches prompt prefixes, the opening part that prompts share, to reduce cost and latency on repeated prompts. It takes effect only during actual message creation.

Token counting addresses the unknown length. A call to `/v1/messages/count_tokens` with the planned `model` and messages returns an estimated `input_tokens` value before sending. The tool can use that number to keep a prompt within the model's context window and to stay within its usage tier's rate limits. Counting is free and applies no caching logic, so it does not replace caching for the style guide.